`docker compose run --rm setup` is the first of three closing commands in a programmatic token rotation for Claude Platform MCP tunnels (research preview) on Docker Compose. It comes after you have incremented the `setup` service's `--token-version` argument and exported the Workload Identity Federation variables. Run all three inside `mcp-tunnel/`, in this order:

```bash
docker compose run --rm setup

export TUNNEL_TOKEN=$(sudo cat data/tunnel-token)
docker compose up -d cloudflared
```